Before announcing automated pull request reviews and fixes to the developers, an IT administrator named Tomasz wants a short eligibility checklist, so that nobody is promised a tool the organization can't turn on.

For Claude Ship, the GitHub pull request agents on Team and Enterprise plans, the checklist covers three organization settings. The agents aren't available when Zero Data Retention is enabled, when the HIPAA configuration is applied, or when the organization uses customer-managed encryption keys. Any one of these rules out all three agents: Code Review (generally available), PR Steward (public beta), and Claude Approvals (public beta). Claude Approvals, which checks pull requests against an approval policy, has further availability limits beyond those three. Tomasz should therefore review the Approvals limits as a separate item, because clearing the three shared conditions doesn't settle whether Approvals is available.